**So the Feature Factory just uses a fixed turn cap to notice when an agent is stuck?**

It detects stuck agents by watching for patterns. Twilio's Michael Carpenter said he added stall detection to the Feature Factory, his Claude Code subagent pipeline, after surveying other autonomous coding systems and finding that nobody relied on fixed turn limits. The pattern detection recognizes three conditions. The same tool called three times with the same input counts as a stall. Alternating patterns count as oscillation. No file changes means the agent is idle. Turn limits still appear in his account: he later added phase retry to preserve partial progress when an agent hit its turn limit.